**Q: I just created a vault and `archived_at` came back null. Did something fail? Also, how should I parse the other dates?**

Nothing failed. In a `BetaManagedAgentsVault` object, the credential store for agent sessions in the Claude API's Managed Agents beta, `archived_at` records the date-time when the vault was archived, and it is null for a vault that isn't archived. Null is therefore what you see in the response to `POST /v1/vaults` for a new vault:

```json
{
  "archived_at": null,
  "created_at": "2026-03-15T10:00:00Z",
  "updated_at": "2026-03-15T10:00:00Z"
}
```

That excerpt also shows the other two dates. Both `created_at` and `updated_at` are strings in RFC 3339 format, so parse them as RFC 3339 timestamps, and let your code accept either a date-time string or null for `archived_at`.